**One import line in TypeScript, two in Python**

A function that approves or blocks `navigate` URLs for the beta browser toolset needs an error class to throw and a type for its first parameter. TypeScript gets both in one statement:

```typescript
import { type BetaURLContext, ToolError } from "@anthropic-ai/sdk/helpers/beta/toolsets";
```

Porting the policy to Anthropic's Python SDK means two statements, because the names sit in different modules: `BetaURLContext` comes from `anthropic.tools.browser`, while `ToolError` comes from the parent `anthropic.tools`.